Whose work is involved, and which terms were accepted, decide where a company starts with Claude's Enterprise Frontier Safeguards (EFS). A company that agreed to the zero data retention (ZDR) terms alone, without the EFS terms, belongs with the User profiles guide. Work done by the company's own team calls for getting EFS for the internal organization. Neither case uses the beta platform path, which is meant for offering EFS to customers.